Your team takes over the review of Safety Cases, and a record of Anthropic personnel access to covered data starts for good, after you save the Enterprise Frontier Safeguards beta on a Claude Platform on AWS workspace. The record is Access Transparency, enabled by the save if it wasn't on already, and it can't be disabled. The handover happens because Anthropic's small, specialized team stops looking at new prompts and responses once the change takes effect. That team's review is Anthropic Human Review, which stays off for as long as the workspace uses the feature.